A developer testing a sports-recap generator has registered a key, a scope and a policy in Okta, but this Python token request still does not succeed:

```python
import os
import httpx2

def fetch_okta_token() -> str:
    response = httpx2.post(
        f"{os.environ['OKTA_ISSUER']}/v1/token",
        data={
            "grant_type": "client_credentials",
            "scope": "anthropic.access",
            "client_assertion_type": "urn:ietf:params:oauth:client-assertion-type:jwt-bearer",
            "client_assertion": build_signed_client_assertion(),
        },
    )
    response.raise_for_status()
    return response.json()["access_token"]
```

The function follows Anthropic's example for Workload Identity Federation (WIF) with Okta, where the returned JWT is exchanged for a short-lived Claude API access token. `build_signed_client_assertion()` stands for code that builds the RFC 7523 assertion, signed with the Okta app's private key.

One setting to check is on the Okta service application. This example might require disabling the app's Demonstrating Proof of Possession (DPoP) requirement. Turning DPoP off to run the example does not settle the production design, which must still meet the organization's security requirements.